**How can I tell whether a person stopped the Claude Meetings assistant or the service did?**

Look at `cause` on the `meeting_assistant_stopped` activity in the Compliance API feed, GET `/v1/compliance/activities`. The activity covers stops by a member and stops by the service. If a member stopped the assistant from the app, `cause` is absent. If the service stopped it, `cause` holds one of these values:

- `asked_to_leave`: someone in the call asked it to leave.
- `participants_not_verified`: it found someone from outside the organization, or it could not read the participant list.
- `service_ended`: the service's other reasons.
- `unspecified`: a reason that has no published value yet.

Because `participants_not_verified` covers two situations, it doesn't by itself prove that an outsider was present.